**Whose account appears when Claude acts from a Slack channel?**

An admin who reviews activity in a tool connected to Claude Tag, the Slack-based way of working with Claude, will find that Claude's channel actions arrive under the agent's own accounts. The reason is that Claude Tag gives Claude dedicated service accounts for channel sessions, and your systems see those accounts on each request. Because of this, what Claude does in a monitoring tool or any other connected system can be attributed to Claude. The exception is a one-to-one DM from someone with a connected Claude account, which uses that person's claude.ai account.